Before signing for reserved throughput, the engineer behind a live sports-caption service measures peak load at 100,000 tokens per minute. All of it goes to Claude Sonnet 5.5 with inference restricted to the US. She plans to commit to exactly that number.

The number is too low. Under a Priority Tier commitment, capacity is measured in committed TPM (tokens per minute), and US-only inference uses it up faster. Every token consumed with `inference_geo: "us"` draws down 1.1 tokens from the committed TPM. From this multiplier alone, her 100,000 tokens count as 110,000 against the commitment.

The 1.1x factor is thus both a price and a capacity burndown rate, in line with how other pricing multipliers, such as those for prompt caching, change burndown. Her sizing should multiply US-only traffic by 1.1 and account for those other multipliers too.